**I'm new to Ruby on AWS and confused by the gem names. Is it `aws-sdk-bedrock` or `aws-sdk-bedrockruntime` for calling Claude?**

To use the Anthropic Ruby SDK with Amazon Bedrock's `bedrock-runtime` endpoint, your Gemfile needs `aws-sdk-bedrockruntime` next to the Anthropic gem:

```ruby
# Gemfile
gem "anthropic", "~> 1.0"
gem "aws-sdk-bedrockruntime"
```

The similarly named `aws-sdk-bedrock` is AWS's Bedrock client. Add `gem "aws-sdk-bedrock"` as well when you want to run Anthropic's example that lists available models.

The `~> 1.0` constraint keeps the SDK on the last major version before API version `2026-10-21`. Claude models numbered 4.6 or lower don't support `2026-10-21` on Bedrock, and requests that send it to them can return a 400 error.